**The log-leave skill in the Employment Counsel plugin**

Anthropic's claude-for-legal GitHub repository contains a plugin for in-house employment law work, called employment-legal or the Employment Counsel plugin. One of its skills, log-leave, adds a new leave to the leave register with the minimum information needed to start tracking deadlines. The leave register is a YAML file that holds the leave entries. The skill is intended for the moment an employee goes on leave and the user wants the tracker to watch three clocks from day one: designation, certification and exhaustion.

A user starts the skill with a slash command. The command can stand alone:

```
/employment-legal:log-leave
```

It can also be followed by a description of the leave, covering the employee or role, the leave type, the jurisdiction and the start date.

Each entry goes into this file:

```
~/.claude/plugins/config/claude-for-legal/employment-legal/leave-register.yaml
```

The log-leave skill does not define its own layout for entries. It uses the leave register format from the leave-tracker agent, and if the register file does not exist yet, Claude is told to create it.

The run ends with a one-line confirmation. That line repeats the employee or role, the leave type, the jurisdiction and the start date, then states the first deadline, both what it is and when it falls. It closes with the sentence "Leave tracker will alert automatically."